Empty output isn't a pass when testing an HTTPS server for the Claude Desktop older-servers change in Claude for Government or Claude Desktop on third-party (3P). The check either failed to run or never reached the server, and dropping the `| grep` part reveals the error. A cipher name after `Cipher is` counts as a pass only when no earlier result matches, meaning neither `Cipher is (NONE)` nor a `sigalg` value beginning with `dsa` or `DSA` appears. These results come from `openssl s_client`:

```bash
openssl s_client -connect git.example.com:443 \
  -cipher ECDHE+AESGCM -groups P-256:P-384:P-521 \
  </dev/null 2>&1 | grep -E 'Cipher is|sigalg'
```